**Q: Claude Code always asks before it uses servers from a repo's `.mcp.json`, right? And how do I redo my earlier answers?**

Not always. The approval prompt for project-scoped MCP (Model Context Protocol) servers, the ones defined in `.mcp.json`, is a security measure shown in interactive sessions. To clear the choices you made there, run:

```bash
claude mcp reset-project-choices
```

Claude Code is unable to display the prompt in `claude -p` runs, in Agent SDK sessions, and in cloud sessions outside a project's threads, so it loads project-scoped servers there without asking. A session started in `bypassPermissions` mode also skips it when `skipDangerousModePermissionPrompt` is set in user or managed settings.